**Why a smaller prompt is not always a cheaper task on the Claude API**

Progressive disclosure means keeping material out of the fixed start of a Claude API request (the prefix, which includes `system` and `tools`) and letting the model fetch it when needed. Moving a reference manual behind a tool is the typical case. The saving on each request is easy to see, but API spend is best judged as cost per completed task. A model that used to read the manual inline may now spend extra discovery turns looking for the same passages, and those turns are billed too.

Anthropic's cookbook workload shows the risk. Wrapping the manual in a tool came out level on cost with the configuration that used explicit cache breakpoints, and accuracy fell. A change of this kind should therefore be run against the project's eval before it is kept.

Deployment carries a second cost. Because these changes alter `system` or `tools`, a conversation that is already under way loses its prompt cache and has to rebuild it. Some Claude models also run the preserved-thinking check, which compares the conversation as sent and treats earlier thinking blocks as invalid after such edits; Anthropic's Preserved thinking page lists those models. On them, the in-flight conversation ends up with invalid thinking blocks in its history as well. Where the harness allows it, apply the new prefix to new conversations only.

One form of deferral avoids the problem. Tools that are declared from the first request with `defer_loading`, so that tool search loads their definitions only when needed, stay valid throughout the conversation, whereas changing the `tools` list partway through does not.